A bare `if err != nil { panic(err) }` is too strict inside the Go loop over `runner.All()`, which drives the SDK's session tool runner for Claude Managed Agents custom tools. It would crash on the one error that is meant to be let through, the error for a terminated session. Adding a second condition exempts that case and leaves all remaining errors to be treated as failures:

```go
if err != nil && !errors.Is(err, anthropic.ErrSessionTerminated) {
    panic(err)
}
```

The exempt error value is `anthropic.ErrSessionTerminated`.